ListThreads, called as `GET /v1/sessions/{session_id}/threads`, returns the threads of one session in Claude Managed Agents (beta). A thread is the event stream of one subagent in a multiagent session. The results are paginated. Python and TypeScript share the method name `client.beta.sessions.threads.list`, and Go uses `client.Beta.Sessions.Threads.List`. The SDKs set the beta header automatically, while raw HTTP requests have to include it.

```http
GET /v1/sessions/{session_id}/threads
anthropic-version: 2026-10-21
anthropic-beta: managed-agents-2026-04-01
x-api-key: <key>
```